Claude Code self-hosted environments are configured through CLI flags and environment variables, and they provide metrics and a health endpoint. One example of a flag is `--agent-proxy-url` on the runner, the program that executes cloud sessions inside the organization's network. Among the environment variables, the runner honors proxy settings such as `HTTPS_PROXY` and `NO_PROXY`. Self-hosted environments are in public beta on Team and Enterprise plans and are off by default.